Boxes of donated books arrive at a public library faster than staff can describe them, so a Python script launches one cataloging agent per box. The librarian who wrote it wants each run limited to $1.25 and wants that limit printed in the log.

Claude Managed Agents (beta) accepts a `budget` argument in `client.beta.sessions.create`, next to `agent` and `environment_id`. With the SDK `client`, an `agent` and an `environment` already set up:

```python
session = client.beta.sessions.create(
    agent=agent.id,
    environment_id=environment.id,
    budget={
        "type": "limit",
        "max_list_cost": {"amount": "125", "currency": "USD"},
    },
)
print(session.id, session.budget.max_list_cost.amount)  # sesn_01... 125
```

The returned session exposes the cap as `session.budget.max_list_cost.amount`. The printed `125` is in US cents, or $1.25 at public list rates. A budget can be attached only at creation, and on Amazon Bedrock most session samples need changes.